Mei works at a market research firm and built an agent with the Claude Agent SDK to gather and summarize material on industry trends. A colleague suggested starting from the `claude_code` preset, the system prompt that the Claude Code CLI uses, and adding her research instructions at the end with `append`.

For this job a custom prompt is the better choice. Most of Claude Code's prompt is coding guidance, and `append` removes none of it. In research, content or operations agents, that guidance competes with the instructions the agent actually needs. Mei should write her own string and pass it as `system_prompt` in Python or `systemPrompt` in TypeScript.

The SDK then sends only what she wrote, which also means the preset's tool guidance and safety instructions are gone, and she has to replace the parts her research agent still needs.